**Whose screen is it? Product surfaces in Linked billing**

With Linked billing, a customer's Claude organization pays, at its own rates, for the Claude API usage that a developer's app bills to it. The feature is part of Claude Platform OAuth, a Beta Service: endpoints, parameters, and behavior can change, and it might not be suitable for production use. Most of what the customer touches is hosted by Anthropic, and a smaller part is built by the developer.

*Anthropic's side.* Approval happens on `auth.claude.com`. The page uses the Claude account that is signed in to the browser and lists only that account's organizations, and the approver needs the Admin or Billing role in the organization being linked. Every screen shows the app's name and a **Cancel** button. After linking, the customer changes the app's spend cap (the monthly US dollar amount that the app can bill them) or unlinks the app on the Linked platforms page of their Claude Console.

*The developer's side.* The button for Linked billing is named "Link your Claude organization". Anthropic documents four things for it: the HTML, the CSS, the colors, and the logo. A front-end team therefore has a documented markup and appearance to work from. The back end handles the rest, which means linking the customer and billing requests to them. That work begins with a test customer.

The split has a consequence for messaging. Anthropic emails the customer's Admin and Billing members when linking completes, but it doesn't guarantee that an email is sent or delivered, and some organizations get no emails at all. The product itself should tell the customer that they are linked.